Starting an agent pod takes 10–30 seconds, covering the image pull and the container boot, according to the Kubernetes tier of the Claude Agent SDK hosting cookbook. To spare new sessions that wait, the tier's gateway service warms up a configurable number of pods ahead of time. A session takes one immediately, and the gateway's supply is refilled in the background afterward. This supply of ready pods is known as the standby pool.